The `tools` list of a Claude Managed Agents agent can hold more than one toolset. For GitHub work it can combine `agent_toolset_20260401`, the built-in agent toolset, with an `mcp_toolset` that points at the GitHub MCP server declared in `mcp_servers`. This is the `tools` argument of `client.beta.agents.create` in the Python SDK, for an agent whose MCP server is named `github`:

```python
tools=[
    {
        "type": "agent_toolset_20260401",
        "default_config": {"enabled": True, "permission_policy": {"type": "auto"}},
        "configs": [
            {"name": "web_fetch", "enabled": False},
            {"name": "web_search", "enabled": False},
        ],
    },
    {"type": "mcp_toolset", "mcp_server_name": "github"},
],
```